An administrator who names a new connect token and also names a new tunnel in Claude Enterprise ends up with two names under different keys, assuming the organization uses customer-managed encryption keys for its MCP tunnels. The token's name is encrypted with Anthropic's key, as are connector URLs and certificate fingerprints. The tunnel's name, like any certificate authority (CA) certificate, is encrypted with the organization's customer-managed key when it is added while that key is active.